"MCP tunnel releases" is the page that supplies the values for verifying a Claude Enterprise MCP tunnel release: the chart version, plus the chart, gateway and client digests, each starting with `sha256:`. Use it in place of the registry, because signed releases that are older pass the signature check as well. If the signing identity changes, the page also gives the new value for cosign's `--certificate-identity-regexp` flag.